While loading a year of answered Claude access requests into a warehouse table, Oluwaseun notices that one column is filled for recent rows and absent for older ones. He wonders whether his import lost data.

Nothing was necessarily lost. The column is `resolution`, an optional field on the Compliance API's `admin_request_resolved` activity from `GET /v1/compliance/activities`. It says how the request was resolved and can be `"decision"`, `"unspecified"` or null. The value `"decision"` means an admin of the organization approved or dismissed the request. Records stored before the field existed omit it, which explains the gaps in older rows.

Values may also be added over time, so Oluwaseun makes the column nullable free text instead of a fixed enumeration. The outcome itself is in the separate field named `decision`, which holds `"approved"`, `"dismissed"` or `"unspecified"`.